**Why a report that looks right can be the dangerous kind**

Small business owners pass their reports on to banks, boards and accountants. For that reason Anthropic's Small Business plugin treats a report that appears correct but is quietly wrong as the dangerous sort of failure. The warning opens a catalogue of such failure modes, written for Claude as part of the plugin's report-builder skill. That catalogue is the gotchas reference file, `gotchas.md`, found in the skill's `reference` folder in the anthropics/knowledge-work-plugins repository on GitHub.